**Lloyd by The L Suite: how many tools, and what are they called?**

Two. The Lloyd plugin, which The L Suite lists in the Claude marketplace, offers one tool named `get_peer_insights` and another named `find_vendors`. Those are the exact identifiers, written in lowercase with underscores, and they make up the full tool list shown for the plugin. Lloyd itself provides in-house counsel insights drawn from The L Suite community, and The L Suite marks it "Members Only," so the plugin and its two tools are meant for members of The L Suite.